**Q: Can Ask Aya hand a worker off to a real person?**

Yes. According to Laura Liibbe, senior director of product at the National Domestic Workers Alliance (NDWA), the organization has a fully staffed worker experience team. Ask Aya is NDWA's AI support tool for domestic workers, built on Claude. When a worker reaches a point in a high-stakes situation, it can give a referral in the chat and also point to that team. Liibbe's example wording, in a Q&A with Anthropic, was "this is a referral, but also contact our team for 1:1 help." She added that NDWA connects with the individuals based on those referrals.